**Fixtures for testing a code execution integration**

*I'm mocking Claude API responses for unit tests of an app that uses the code execution tool. Which kinds of blocks should my fixtures include, and can I put all the text first?*

Mix them, because real responses interleave text with tool result blocks. Cover these types:

- `text`, Claude's explanation
- `server_tool_use`, what Claude is doing
- `bash_code_execution_tool_result`, code execution output
- `text_editor_code_execution_tool_result`, file operation results
- `code_execution_tool_result`, code execution output that appears only in some requests

The last one is possible when another tool in the request lists code execution in its `allowed_callers`, as `web_search_20260209` and later versions do by default.